`ant auth print-credentials --access-token` renews the access token that `ant auth login` stored, which the Anthropic Ruby SDK doesn't renew itself. If the token has expired or expires within 2 minutes, the command renews it and saves the new one. Redirecting to `/dev/null` keeps the token out of your terminal and logs. Should the command warn that renewal failed, sign in again with `ant auth login`.

```bash
ant auth print-credentials --access-token > /dev/null
```